The hookify plugin's help lists checks for a hook that does not trigger. The rule file must be in the `.claude/` directory, its frontmatter must have `enabled: true`, and its pattern must be valid regex. The pattern can be tested from the command line by substituting it and some sample text into this command:

```bash
python3 -c "import re; print(re.search('your_pattern', 'test_text'))"
```